**Design review briefing: three mistakes in Zoom bot projects**

The partner-built Zoom plugin for Claude, published in Anthropic's `anthropics/knowledge-work-plugins` GitHub repository, includes a skill named `/build-zoom-bot` that guides work on Zoom meeting bots, recorders, and real-time media workflows. The skill names three common mistakes, and each can be turned into a question for a design review.

| Mistake, as the skill words it | Question for the review |
|---|---|
| "Treating batch transcription and live media as the same workflow" | Does the design handle these as two separate workflows? |
| "Designing the bot before defining join authority and auth model" | Were join authority and the auth model defined before design work began? |
| "Forgetting post-meeting storage and retry behavior" | Does the plan say what is stored after the meeting and how retries work? |

The three errors differ in kind. The first merges two workflows that should stay distinct. The second is a matter of order, since the skill expects join authority and the auth model to be defined first and the bot designed afterwards. The third is an omission concerning storage once the meeting is over, together with retries.

These warnings sit beside the five areas that `/build-zoom-bot` covers: bot architecture; meeting join strategy; real-time media and transcript handling; backend orchestration; and storage, post-processing, and event flow design. A reviewer can raise the transcription question while discussing media and transcript handling, the authority question while discussing join strategy, and the storage question while discussing the fifth area.